**Glean as "enterprise memory"**

Glean's listing in the Claude marketplace presents the product as an AI assistant's "enterprise memory". By Glean's description, this means that Claude and other MCP-enabled applications have deep knowledge of a company's context wherever the user works. The same listing also mentions custom agent workflows, which it says enable automation tailored to the organization. Both points are claims made in the listing for the Glean connector.